An entry in `.mcp.json` shows that an MCP connector has been declared, not that it works, and marking it ✓ on that basis would mislead a user into believing it is wired up. For this reason Claude is instructed, when probing integrations for Anthropic's litigation-legal plugin, to reserve ✓ for connectors where a tool call really succeeded. Connectors that are configured yet untested are marked ⚪, with one line explaining how to confirm them. The rule appears in the `cold-start-interview` skill of the anthropics/claude-for-legal repository.